**Fast repeat runs of Python tools from a skill**

When an Agent Skill asks an agent to run a Python tool such as ruff or black again and again, speed on later runs comes from caching, and isolation comes from running each package in its own environment. The tool that provides both is `uvx`, distributed with uv. A line such as the one below can sit in the `SKILL.md` instruction file with no bundled script behind it. Having Python is not sufficient, because `uvx` needs its own install.

```bash
uvx ruff@0.8.0 check .
```